HistoPLUS is the AI agent that the Owkin connector currently powers, according to Owkin's listing in the Claude marketplace. Owkin, a company that builds AI agents for biology, describes HistoPLUS as an agent that takes H&E slides from the TCGA database and transforms them into granular, queryable insights. The listing names the TCGA database as the origin of the slides that the agent works on.